**Q: I pressed `←` to send my Claude Code session to the background and fired off a quick `!` command right then. It got stopped. It used to finish anyway, didn't it?**

It did, and the change was deliberate. Before version 2.1.296, a turn or `!` command that began while the session was moving to the background could finish out of sight. Claude Code 2.1.296, released October 9, 2026, changed `←` so that such a turn or command is stopped instead. The condition is timing: it applies to work started during the move to the background. Relatedly, 2.1.295 (October 8, 2026) added a "Backgrounding cancelled" message for when you stop the turn while `←` waits for the current tool to finish.